**`computer_toolset_20260801` on Claude Opus 5.6 and Claude Sonnet 5.6**

`computer_toolset_20260801` is the computer use toolset that Claude Opus 5.6 and Claude Sonnet 5.6 require. It is generally available and needs no beta header. These two models reject the earlier computer use tools, and Amazon Bedrock is no exception. The earlier tools are `computer_20251124` and the versions before it, which have beta status on the Claude API, Claude Platform on AWS, Bedrock, Vertex AI and Microsoft Foundry.